A museum's digitization team has 250 photographed pages of a ship's logbook and wants one request to cover the whole volume. A curator tested the idea on claude.ai, hit a cap at 20 uploads in a message and concluded that the job was impossible.

The cap depends on where the images are sent and on the model:

- claude.ai accepts 20 images for each message.
- The Claude API accepts 100 images for each request on models with a 200k-token context window.
- The Claude API accepts 600 images for each request on all other models.

For the logbook, a model with a 200k-token context window needs at least three requests. On any other model, 250 `image` blocks fit within the count limit. The request size limit, 128 MB on the first-party Claude API, applies separately, and requests with more than 20 images have a stricter per-image dimension limit.